**Q: I've got the subtransactions saved as JSON. What command does the TRES ASC 845 swap skill run next, and can I pick the account by number?**

The tres-asc845-swap-reprice-skill, in the TRES Finance plugin for Claude Code, runs `orchestrate_reprice.py` from its `scripts/` directory:

```bash
cd "${CLAUDE_PLUGIN_ROOT}/skills/tres-asc845-swap-reprice-skill/scripts" && \
python3 orchestrate_reprice.py \
  --input /path/to/swap_reprice_input.json \
  --account-name "Swaps Clearing Account" \
  --output /path/to/reprice_plan.json \
  --mutations-output /path/to/reprice_mutations.json
```

To filter by ERP account number, use `--account-value` in place of `--account-name`. When the user has requested activity filters, add `--activity-tags`, for example `--activity-tags SWAP "STAKING LOCKUP"`. The script handles the MCP response shapes, the account filter, the preview and the mutation JSON.